**SlidesGPT in the Claude Marketplace**

SlidesGPT is a plugin listed in the Claude marketplace on claude.com. It can be added to Claude, and its purpose is to make presentations and slides with AI and then export them to PowerPoint. The listing sums this up in one line: "Make presentations and slides, export to PowerPoint." An "Add to Claude" link appears on the same page.

The listing describes a workflow with three stages. The user begins by naming a topic that the presentation should be about. SlidesGPT then generates the presentation slides. Finally, the user can export the result to PowerPoint. The first and last stages belong to the user, who supplies the subject and decides to export, while the middle stage, producing the slides, is the part that SlidesGPT performs.

Under the heading "Tools," the marketplace page names two tools that the plugin provides:

- `create_slides`
- `apply_theme`

Both identifiers are written in lowercase, with an underscore joining a verb to a noun. The listing presents them by name only.

Taken together, the SlidesGPT listing describes a presentation generator that starts from a topic chosen by the user, produces slides, ends with an optional PowerPoint export, and comes with the two tools `create_slides` and `apply_theme`.